A year ago, an IT automation engineer named Oren watched his browser's network traffic while using the Claude for Government Admin Console, copied an address he saw there, and built a weekly script around it. In late November the script began to fail, although the console itself worked normally.

A likely cause is release 2026.11.19.1 of Claude for Government. It included a breaking change that removed a few undocumented admin routes, that is, addresses outside the documented APIs. The Admin Console and the documented APIs kept working as before.

Oren should check whether the failing call goes to an undocumented route. If it does, the step to take is to contact his Anthropic representative about the script. Calls in the same script that use the documented APIs weren't affected by the removal.